**Time horizons in Anthropic's guidance on AI-accelerated offense**

Anthropic's post "Preparing your security program for AI-accelerated offense" works on several time scales. Some are patching targets and others are forecasts measured from when the post was written.

- **Already, at publication.** Anthropic stated that publicly available models less capable than Claude Mythos Preview, its newest frontier model at the time, could find serious vulnerabilities that traditional reviews had long missed. It also said defenders who adopt AI tools can gain speed just as attackers can.
- **Within 24 hours.** This is the recommended deadline for patching internet-facing applications, and the clock starts when an exploit becomes available.
- **Within days.** Anthropic recommends this target for other vulnerabilities.
- **The next 30 days.** The Exploit Prediction Scoring System (EPSS), which Anthropic recommends for prioritizing patches, estimates each day the probability that a given Common Vulnerability and Exposure (CVE) will be exploited in this period.
- **Before long.** Anthropic said "it will not be long" before models with capability levels similar to Claude Mythos Preview are widely available.
- **Within the next 24 months.** Anthropic forecast that AI models would find vast numbers of bugs that had gone unnoticed in code, possibly for years, and chain them into working exploits.
- **Over approximately the next two years.** Anthropic expected far more pressure on the processes for receiving, prioritizing and fixing vulnerabilities, in an organization's own code and in purchased vendor software. It advised that Vulnerability Management processes plan for many more patches from vendors and upstream.